`pause_turn` sits beside `tool_use` as a stop reason that a streaming beta tool-runner loop in the Claude TypeScript SDK lets through. It does not indicate truncated tool input, so a truncation guard must exclude it. Starting with `@anthropic-ai/sdk` 0.121.0, the runner resumes the paused turn without help from application code.

```typescript
const hasToolUse = message.content.some((b) => b.type === "tool_use");
const cutOff =
  hasToolUse && message.stop_reason !== "tool_use" && message.stop_reason !== "pause_turn";
```